# One gate for every new checkpoint: a Python sketch

A verifier for the Access Transparency transparency log (beta) runs on your infrastructure and trusts no API response until it verifies against your derived origin and your saved checkpoint, the signed tree size and root hash from the previous run. New checkpoints reach it three ways: from the checkpoint endpoint on the first run, inside a consistency proof response on later runs (request the proof from your saved tree size, and the latest checkpoint comes with it), and inside an inclusion proof response. Routing all three through one function keeps the order right. The helpers and attributes here are your own code.

```python
def admit(new, held, org_uuid, required_keys, proof):
    origin = f"axt.anthropic.com/{org_uuid}".encode()
    if new.first_line != origin:
        raise Rejected("origin")
    if not required_keys:
        raise Rejected("no required key")
    for key in required_keys:
        check_signature(new, key)
    if held is None:          # first run
        return new
    if new.size < held.size:
        raise Rejected("log shrank")
    if new.size == held.size:
        if new.root != held.root:
            raise Rejected("roots differ")
    else:
        verify_rfc9162_consistency(held, new, proof)
    return new
```

The origin comparison is byte for byte and precedes everything else.

Build `required_keys` from Published key fingerprints: every key listed as signing on the fetch date, except keys with algorithms you do not support and, before February 12, 2027, the ML-DSA-65 key. On a planned rotation's switch date, include whichever ECDSA key, old or new, the checkpoint names. Each key in the list needs a valid signature.

No audit path may be walked against a checkpoint from an inclusion proof response until that checkpoint has passed the gate and been linked into your history. When the run ends, store the verified checkpoint and a record of each verified event as evidence and as the next run's baseline.